An IT lead at a design agency needs to take one departing intern out of the client projects group today, and she would like a single terminal command. Her agency is a Claude Enterprise organization, the only kind that can use the RBAC Groups API.

The Claude API's Remove RBAC Group Member endpoint works from curl. She sets `RBAC_GROUP_ID` to the group's ID, `USER_ID` to the intern's user ID and `ANTHROPIC_API_KEY` to her key, then runs:

```bash
curl https://api.anthropic.com/v1/organizations/rbac_groups/$RBAC_GROUP_ID/members/$USER_ID \
    -X DELETE \
    -H 'anthropic-version: 2026-10-21' \
    -H "Authorization: Bearer $ANTHROPIC_API_KEY"
```

`-X DELETE` sets the method, the key travels as a Bearer token, and the `anthropic-version` header is optional. The command cannot alter a group provisioned by an identity provider (source type `"scim"`).